A real client and a professor reading the work are the two differences that new law clinic students are told to expect between practice and their first real case, which should otherwise feel similar. They hear this after a recap of the intake, the drafted document and the research roadmap they have just completed, and are then directed to `/ramp --card` for a one-page reference. These are the final words of the `/ramp` onboarding walkthrough in the legal-clinic plugin of Anthropic's claude-for-legal repository.